A quality lead at a small AI company worries that upgrading the model inside her product could quietly break behavior users like. Cognition, which makes the AI software engineer Devin, handles this with its own internal evals, meaning tests that score a model on parts of software engineering. CEO Scott Wu told Anthropic about three kinds. One measures how well a model mechanically performs an edit in a file. Another measures how well it locates the right codebase files for an issue the user described. End-to-end evals cover what a software engineer would be expected to do. Walden Yan, Cognition's co-founder and CPO, said the long set of evals gives Cognition confidence that swapping in a new model doesn't regress important Devin product behaviors.